**Semantic search versus agentic search**

Semantic search works by "chunking" the relevant context, embedding the chunks as vectors, and querying those vectors to search for concepts. In its September 29, 2025 article on the Claude Agent SDK, Anthropic compares it with agentic search, where Claude looks through files using bash scripts like `grep` and `tail`. Anthropic says semantic search is usually faster but less accurate, more difficult to maintain and less transparent. Its suggestion is to start with agentic search and add semantic search only if faster results or more variations are needed.